**Q: I'm new to MCP and my client has only a few tools. I read that you're always supposed to use progressive discovery. Do I have to build it now?**

You don't. For a small set of tools whose definitions take up only a small part of the context window, loading all of them is fine.

Progressive discovery means that a Model Context Protocol (MCP) host holds tool definitions back from the model and loads them into context only as needed. It is best used when definitions take up large parts of the context window. The signal to watch is the share of context that the definitions occupy: once they take up a significant part of the available window, an MCP client should switch to progressive discovery. Until then, passing all definitions to the model is a reasonable design.